A scope's realm role, created in Keycloak for one scope of an MCP server that self-hosted Claude Managed Agents use, comes with three restrictions. It holds no other role. It is left out of the default roles. It is also left out of every group. These rules apply to the roles added during the first setup and to the role for each scope added afterward.